Two servers at a craft brewery run the tunnel stack under Docker Compose, so that Claude can read fermentation data through an MCP tunnel in Claude Enterprise. The second host was added later. The brewery's developer needs to know which certificate authority (CA) the install uses and wonders which machine to log in to.

He uses the first host, and works in the install's deployment directory. For release 3.0.0 or later, on an install that doesn't use its own server certificate, the command is:

```bash
sudo cat data/ca.crt | openssl x509 -noout -fingerprint -sha256 | cut -d= -f2 | tr -d : | tr A-F a-f
```

It prints a SHA-256 fingerprint of 64 hexadecimal characters, which he matches to a CA under **Certificates** on the tunnel's page. He does this before asking an Owner to revoke a CA, because requests fail immediately on any install still using a revoked one.